**`/contact_center/inboxes` and `/contact_center/inboxes/{inboxId}`**

In the Zoom Contact Center API, the collection path `/contact_center/inboxes` lists inboxes on GET, creates an inbox on POST and deletes inboxes on DELETE. The single-inbox path `/contact_center/inboxes/{inboxId}` gets an inbox on GET and updates it on PATCH. The endpoint inventory in the Zoom plugin, part of Anthropic's knowledge-work-plugins repository, shows no DELETE on the single-inbox path.

```
GET    /contact_center/inboxes             listInbox
POST   /contact_center/inboxes             inboxCreate
DELETE /contact_center/inboxes             inboxesDelete
GET    /contact_center/inboxes/{inboxId}   getInbox
PATCH  /contact_center/inboxes/{inboxId}   inboxUpdate
```